An engineer building a Claude Code mod has a button in the strip above the prompt that opens a larger panel. The panel appears, but its keyboard shortcuts do nothing, and he can't see why.

The authors of Replay Theater, a mod in the anthropics/claude-code-playground repository, dealt with the rule behind this: a pane only takes the keyboard while nothing else holds it. When someone presses the Replay button in the band above the prompt (the `AbovePrompt` band), the band is what holds the keys.

Replay Theater handles it in two steps. It hides the band, and it waits briefly before it opens the pane. The pane can then take the keyboard for its hotkeys, `n` for the next step, `p` for the previous step and `c` to close. The engineer can follow the same order in his own mod.